**Upgrade note: the `[1m]` suffix in Claude Code on Amazon Bedrock**

The `[1m]` suffix is text appended to a model ID to select a model's 1M token context window variant. Whether you need it on Amazon Bedrock depends on the model and on your Claude Code version.

**Earlier behavior.** Before Claude Code v2.1.287, the Fable models and Opus 4.7 and later ran with a 200K context window by default on the Bedrock Invoke API. They reached the 1M window there through a `[1m]` suffix.

**Current behavior.** Fable models, Sonnet 5 and later, and Opus 4.7 and later use the 1M window by default, and no suffix is needed. That holds on the Invoke API and also on Mantle, the Bedrock endpoint that serves Claude models through the native Anthropic API shape. Haiku 5.5 has the 1M default as well, on the Invoke API.

**Where the suffix is still the route.** Opus 4.6 and Sonnet 4.6 on the Invoke API reach 1M when you select their `[1m]` variant. If the Bedrock setup wizard pins either of them, it presents a 1M context option. If you pinned the model manually, add `[1m]` to the end of the model ID.

**What to check after upgrading.** A team on Opus 4.7 over the Invoke API that never used the suffix moves from a 200K default to a 1M default at v2.1.287. A team on Opus 4.6 or Sonnet 4.6 should keep the `[1m]` variant selected if it wants the larger window.